"Estate and tax are the layers of a client's plan that have to be exact," said a company quoted on Anthropic's page for Claude for Financial Advisors. It claimed that inside Claude its record of those positions answers questions directly, "with every figure tracing back to the source document that produced it." The company, which says advisors trust it as their system of record for clients' estate and tax positions, is Wealth.com.